**Where `effort` must be set in Claude Managed Agents**

`effort`, the level that determines how hard Claude works on each inference call, takes effect when it is set on the agent. An effort level written inside a per-session model override is not applied. In the Claude Managed Agents beta, put it in the `model` object at agent creation, as in this Anthropic Python SDK call:

```python
import anthropic

client = anthropic.Anthropic()
agent = client.beta.agents.create(
    name="standards_researcher",
    model={"id": "claude-sonnet-5-5", "effort": "high"},
    betas=["managed-agents-2026-04-01"],
)
```